One Kubernetes Secret is deleted and another stays at the end of a self-stored connect token replacement for a Claude Enterprise MCP tunnel on Helm. Once every pod is confirmed to read only the new Secret, remove the old one, which holds the leaked token. You identify it by the previous `tunnel.connectTokenSecret` value, noted at the outset. Leave alone the Secret named after the install, which is `mcp-tunnel` unless you use another install name.